**Picking the first number from data**

The maker of a genealogy research agent is torn between copying a token allowance from another project and guessing one. Some family trees take a few lookups, and others take dozens.

Neither a borrowed default nor a guess suits a task budget, the beta Claude Messages API setting (`output_config.task_budget`, header `task-budgets-2026-03-13`) that gives a model such as Claude Opus 5.6 an advisory token total for an agentic loop. The right value depends on how long this agent's tasks really run:

1. Run a representative sample of searches with no `task_budget` set.
2. Record the total tokens spent on each task.
3. Set the first budget at the 99th percentile of those totals.
4. Check how the model's behavior changes, then move the budget up or down.

An undersized budget can lead to refusals or early stops.